**monday.com AI Connector: surfacing risk**

The monday.com AI Connector lets agents bring problem work to light, according to its listing in the Claude marketplace. Three kinds of problem are named there: overdue work, at-risk work and deadline risk. Agents can surface them across five parts of monday.com, which are boards, items, owners, projects and portfolios.